**Q: I've installed the computer-use-best-practices quickstart from Anthropic's claude-quickstarts repository. How do I actually give Claude a task?**

Pass the task as a plain-language string to the `computer_use` module:

```bash
python -m computer_use "open TextEdit and type hello world"
```

The command opens an interactive session. It prints a safety banner, checks your macOS permissions, and only then enters the agent loop, in which the model calls tools and the program carries them out. The quickstart targets macOS only and is a reference implementation for instructional purposes. Its agent has full control of your real mouse, keyboard and screen with no safeguards, so its README strongly discourages running it outside a virtual machine and says to use a disposable macOS VM.